**Q: We want to stop running the same Claude Code jobs by hand, but there seem to be several ways to automate it. Where do we begin?**

Begin with cloud scheduled tasks, which used to be called routines. They run on Anthropic's managed infrastructure, so you build and host nothing, and they are the default for repeat work. Be aware that they are a research preview.

The other options give you more control, and you should move to them only when a job needs it:

- **Headless mode (`claude -p`)**: the job needs your own pipeline and you want to pipe data through a script.
- **`--bare`**: CI needs an identical setup on every machine.
- **The Agent SDK**: the work belongs inside your own product.

Headless mode and the Agent SDK both run Claude Code from your own code.